Only the employee and the owner know when a worker with a missed punch actually stopped work. A believable guess would produce an incorrect paycheck while the report still appeared right. For that reason Claude is instructed to raise timesheet anomalies with the owner instead of fixing them quietly. This reasoning and rule belong to payroll-prep, one of the skills in the small-business plugin from Anthropic.